**How many branches does my group-handling code need in an Inference hooks server?**

Three. `actor.groups` names the groups of the user behind a request in a Claude Enterprise organization, and it reaches your AI security server in one of these forms:

1. A list of objects, each giving one group's `name`, such as `[{ "name": "Finance" }]`.
2. An empty list: the user is in no groups.
3. Null or absent: the groups aren't known.

```python
# Python; frame is the parsed request body
groups = frame["actor"].get("groups")
if groups is None:
    state = "unknown"
elif not groups:
    state = "no groups"
else:
    state = [g["name"] for g in groups]
```

Keep the second and third cases apart. Unknown is not the same as empty, and it needs its own default policy.